Ferry passengers text a Go-based help line with questions about the weather and fare totals. The two functions are finished, and the remaining job is the back-and-forth with Claude until an answer is ready.

That job belongs to the tool runner, a beta helper in the Claude API's Go SDK that runs tools when Claude calls them and manages conversation state. `getWeather` and `calculateSum` below were created with `toolrunner.NewBetaToolFromJSONSchema`:

```go
runner := client.Beta.Messages.NewToolRunner(
	[]anthropic.BetaTool{getWeather, calculateSum},
	anthropic.BetaToolRunnerParams{
		BetaMessageNewParams: anthropic.BetaMessageNewParams{
			Model:     anthropic.ModelClaudeOpus5_6,
			MaxTokens: 1024,
			Messages: []anthropic.BetaMessageParam{
				anthropic.NewBetaUserMessage(anthropic.NewBetaTextBlock("Weather in Dover? And 18 + 9?")),
			},
		},
	},
)

for message, err := range runner.All(ctx) {
	if err != nil {
		log.Fatal(err)
	}
	fmt.Println(message)
}
```

In Go the slice of tools is the first argument. The model, token limit and messages follow, nested in `BetaMessageNewParams`. Every pass over `runner.All(ctx)` delivers an `err` that needs checking.